**Annotated log: one Claude Messages API response, field by field**

The excerpt below shows part of a `POST /v1/messages` response with illustrative values. The request supplied `diagnostics`, the option that has the API report prompt-cache divergence from an earlier request.

```json
{
  "type": "message",
  "content": [
    {"type": "container_upload", "file_id": "<file id>"},
    {
      "type": "bash_code_execution_tool_result",
      "tool_use_id": "<tool use id>",
      "content": {
        "type": "bash_code_execution_tool_result_error",
        "error_code": "output_file_too_large"
      }
    }
  ],
  "diagnostics": {
    "cache_miss_reason": {
      "type": "model_changed",
      "cache_missed_input_tokens": 1200
    }
  }
}
```

**First block.** The type `container_upload` stands for a file uploaded to the container. Apart from `type`, its only field is the file's `file_id`.

**Second block.** The bash code execution tool returned an error, not a `bash_code_execution_result`, so `stdout`, `stderr` and `return_code` do not appear. The code `output_file_too_large` is one of five that a `bash_code_execution_tool_result_error` can carry. The other four are `invalid_tool_input`, `unavailable`, `too_many_requests` and `execution_time_exceeded`.

**Diagnostics.** The `cache_miss_reason` has `type: "model_changed"`, which is the `CacheMissModelChanged` object. The API returns it when either `model` or `speed` differs from the previous request's value. An engineer who reads this log and finds the same `model` in both requests should look at `speed` next. The number in `cache_missed_input_tokens` is the approximate count of input tokens that would have been read from cache had the prefix matched the previous request, about 1,200 here.